**Q: When is it worth adding a second agent just to check the first one's output?**

Anthropic's April 2026 article on multi-agent coordination patterns calls that setup generator-verifier: a generator agent produces output and a verifier agent accepts it or returns it with feedback. Anthropic recommends it under two conditions: output quality is critical, and the evaluation criteria can be made explicit. It names code generation as one effective use, with one agent writing the code and another writing and running tests. Fact-checking, rubric-based grading and compliance verification are also on its list. More generally, Anthropic says the pattern is effective in any domain where an incorrect output costs more than an additional generation cycle.